**Q: Two permission questions about Claude Code. If a hosted session's container restarts while a prompt is waiting on me, do I get asked from scratch? And does Claude need approval to open a screenshot that I pasted?**

The answer to both became no in Claude Code 2.1.275 (September 17, 2026).

Hosted sessions were changed to keep an unanswered permission prompt up after a container restart, instead of asking again.

For images, the release improved where pasted and attached ones are stored. They began to be saved in a place where Claude can open them as files without a permission prompt, and this includes Desktop and VS Code.